**Do I have to rewrite my union handling for beta Managed Agents events in Java SDK v3, now that the single-member `Type` enums are removed?**

Code that tells a union's variants apart with its `is*()` and `as*()` methods or its visitor needs no change, so keep using those.

What changes in Java SDK v3, for Claude API version 2026-10-21, is reading the type directly where it is a required field with one possible value. There `type()` is gone, and `_type()` returns a `com.anthropic.core.JsonValue` that you compare with the string wrapped the same way:

```java
// Before
if (message.type().equals(BetaManagedAgentsAgentMessageEvent.Type.AGENT_MESSAGE)) {}

// After
if (message._type().equals(JsonValue.from("agent.message"))) {}
```